**Finance wants Bedrock costs from Claude apps gateway grouped by team. What has to happen on the AWS side?**

Use Amazon Bedrock application inference profiles:

1. Create a profile for each combination of team and model.
2. Tag every profile with its team, then activate that tag as a cost allocation tag.
3. Let the role that signs the upstream's Bedrock requests invoke the `application-inference-profile/*` ARNs.

Take care with step 3. The signing role is normally the gateway's principal (ECS task role or EKS IRSA role), but when the upstream uses `assume_role`, it's the assumed role that needs the permission.

AWS billing then groups spend by the activated tag. In `gateway.yaml`, you still have to give each team its own model id under `models` and pin IdP groups to those ids under `managed`.